# Glossary of Security posture activity terms

These definitions cover Security posture activities in the Claude Compliance API Activity Feed, served by `GET /v1/compliance/activities`.

**Security posture activity.** One element of the response's `data` array whose `type` is `org_security_control_attestation_updated`. The query parameter `activity_types[]=org_security_control_attestation_updated` restricts a request to these. Besides `type`, an activity includes `id`, `created_at`, `organization_id`, `organization_uuid`, `actor`, `control`, `action` and `status`.

**Security control.** A single recommended setting or practice. The `control` field names it, for instance `directory_sync_enabled`.

**Attestation.** What a person has put on record about a control.

**`action`.** The event that befell the attestation. The value `attested` says that an attestation was recorded for a control that had none before.

**`status`.** The value that the attestation holds. `accepted_risk` (Accepted risk) states that the control is not in place and that the organization accepts the risk.

**`actor`.** For an `attested` activity like the one below, the person who attested. The object has `type` `user_actor` along with `email_address`, `user_id`, `ip_address` and `user_agent`.

**`created_at`.** For this same activity, the moment of the attestation.

An excerpt puts the terms together:

```json
{
  "type": "org_security_control_attestation_updated",
  "created_at": "2026-10-20T15:04:00.220114Z",
  "actor": {
    "type": "user_actor",
    "email_address": "priya@example.com"
  },
  "control": "directory_sync_enabled",
  "action": "attested",
  "status": "accepted_risk"
}
```

In words: at 15:04 UTC on October 20, 2026, priya@example.com recorded the first attestation then standing for `directory_sync_enabled`, saying that the control is not in place and the risk is accepted. More fields and values exist than this glossary lists.